`ProjectDoc` is the object that describes a plain text project document in the Claude Compliance API's List project attachments response. Its fields are:

- `type`: `"project_doc"`
- `id`: the project document identifier, for example `claude_proj_doc_abcd`
- `created_at`: a string
- `filename`: the display name, such as `document.txt`
- `mime_type`: always `text/plain`
- `updated_at`: the last-modified timestamp, a string or null

`updated_at` is reserved for future use and is currently always null.